**Q: I've worked with Zoom OAuth before. Am I right that every Conference Room Connector endpoint has both an admin and a master scope?**

That's correct according to the granular scopes reference in the Zoom plugin from Anthropic's knowledge-work-plugins repository. Conference Room Connector (CRC) scopes all start with the `crc` prefix, and the reference lists every CRC endpoint twice over, once with a scope ending in `:admin` and once with one ending in `:master`. "List Managed Rooms", for instance, appears with `crc:read:list_rooms:admin` and `crc:read:list_rooms:master`. The CRC endpoints fall into five groups: Account, API Connector, Cisco/Polycom Rooms, Participant and Room Template.